# Questions and Answers on the mcp-integration Skill

**What is this skill, and where is it found?**
It is version 0.1.0 of a guide to integrating Model Context Protocol (MCP) servers into Claude Code plugins. It belongs to plugin-dev, a toolkit of seven skills in the anthropics/claude-plugins-official repository on GitHub.

**Which requests call for it?**
Its description quotes "add MCP server", "integrate MCP", "configure MCP in plugin", "use .mcp.json", "set up Model Context Protocol" and "connect external service". A mention of "${CLAUDE_PLUGIN_ROOT} with MCP" also counts, as does a discussion of SSE, stdio, HTTP or WebSocket server types.

**What does its local server example contain?**
The stdio (local process) example defines a filesystem server with `"command": "npx"` and `"args": ["-y", "@modelcontextprotocol/server-filesystem", "/allowed/path"]`, in which the path is a placeholder. Its `env` block sets `LOG_LEVEL` to `debug`.

**Can `env` values come from the user's shell?**
They can, as in `"env": {"API_KEY": "${MY_API_KEY}", "DATABASE_URL": "${DB_URL}"}`. The skill advises listing all required environment variables in the plugin README.

**How are a server's tools named?**
A prefix is added automatically, producing `mcp__plugin_<plugin-name>_<server-name>__<tool-name>`. With `asana` as both plugin and server, the skill's example reads `mcp__plugin_asana_asana__asana_create_task`.

**How does a command pre-allow those tools?**
It puts their full names in the `allowed-tools` field of its frontmatter, for instance `"mcp__plugin_asana_asana__asana_create_task"` and `"mcp__plugin_asana_asana__asana_search_tasks"`. The wildcard form looks like this:

```markdown
---
allowed-tools: ["mcp__plugin_asana_asana__*"]
---
```

The skill marks the wildcard "use sparingly" and, for security, prefers specific tool names.